Gustavo is retiring an old linter plugin that nobody maintains. His draft announcement asks every developer to open their Claude Code settings files and delete the lines that mention it, and he expects most people to ignore it.

The marketplace's `renames` map can do that cleanup. This top-level map in `marketplace.json` records what became of former plugin names, and a `null` value means the plugin is gone. Gustavo removes the entry from `plugins` and adds:

```json
"renames": {
  "legacy-linter": null
}
```

After he pushes, a user who still has `legacy-linter` enabled sees `Removed from the "your-marketplace" marketplace`, where the quoted name is the marketplace's own. Claude Code drops the old key from the user, project, and local settings scopes. To also uninstall the removed plugin from users' machines, he can set `"forceRemoveDeletedPlugins": true` at the top level of `marketplace.json`.